# The reference loop of Claude Commerce Agents

Of the three ways to run the agents in `anthropics/commerce-agents`, the Messages API path is the reference loop. The retail, travel, telecom and entertainment examples are host applications built around it, and they expect the session id in an `X-Session-Id` header.

A host imports the config class from `shopping_agent` and the agent class from `shopping_agent_runtime`. It supplies three things: its backend implementation, the directory of skills, and a config.

```python
from pathlib import Path

from shopping_agent import ShoppingAgentConfig
from shopping_agent_runtime import ShoppingAgent

agent = ShoppingAgent(backend=your_backend, skills_dir=Path("shopping-agent/skills"),
                      config=ShoppingAgentConfig(brand_name="Your Store"))
async for event in agent.stream_turn(messages, session, state):
    ...
```

`stream_turn` is iterated asynchronously and takes the messages, the session and the state.

One of its events, `turn_complete`, lets the host confirm that prompt caching works. The value to read is `cache_read_input_tokens`, which also appears in the line each model call logs on its runtime's logger. If the value is zero on a second turn, the prefix changed between turns.

The loop is not tied to one platform. The runtimes take any `anthropic` client passed as `client=`. The Agent SDK runtimes choose the platform differently, taking it from the CLI environment. The repository's `docs/deployment.md` explains deployment on GCP Vertex AI, AWS Bedrock, Microsoft Foundry and through gateways.